**Whose rights to review on an SSH remote host**

An administrator who wants to know what a remote Code session can do on a Linux or macOS machine should look at one account's permissions there, including any `sudo` rules that apply to it. That account is the SSH user. Claude Desktop on third-party (3P) places a remote server and the Claude Code engine on the host for SSH remote sessions, and the two processes run under that user's identity. SSH remote sessions are available from Claude Desktop 1.40609.0.